A backend developer named Tomás stores each flagged payment as one document and lets his review agent overwrite it. After a few updates, he can no longer tell what was decided, what happened along the way, or whether a payment authorization was used twice.

The fraud-review agent in the Claude Cookbook, built on Claude Managed Agents with MongoDB Atlas, gives him a layout to copy. It splits state across four collections in one cluster:

- `transactions` is the operational record, where each case advances from pending to approved or rejected.
- `transaction_decisions` holds immutable verdicts.
- `audit_events` is an append-only trail, meaning entries are added and never rewritten.
- `mandate_receipts` powers double-spend detection.

The current status of a case lives in `transactions`, while verdicts and history accumulate separately. The application reaches all four collections in Python through a single `pymongo` connection.